**Q: Who should help draft the adverse events part of a protocol built on the NIH/FDA template in Anthropic's clinical-trial-protocol skill, and what should we weigh?**

The template, FDA-Clinical-Protocol-Template.md in the anthropics/healthcare repository, suggests that you consider developing Section 8.3 (Adverse Events and Serious Adverse Events) in consultation with the study Medical Monitor. It names three things to take into account: the risks of the study intervention (the drug, biologic or device under test), the risks of the other study procedures, and the characteristics of the study population. Vulnerable populations such as children are its example of a population characteristic that deserves attention.